**Q: When should anyone actually touch `inference.thinking_binding` on self-hosted Claude Managed Agents? I'd rather leave defaults alone.**

Two situations call for a change. The setting controls whether the server sends the `thinking.block_binding` field and the `thinking-binding-controls-2026-08-01` beta.

First, with the `gateway` provider it defaults to `false`. Turn it on if your model gateway forwards both the field and the beta. It applies there only with `format: anthropic-messages`.

Second, turn it off if turns fail because your provider or gateway refuses the field or the beta. A refusal doesn't always fail the turn, since for some refusals the server resends the call without them. Switching it off has a cost: models that omit thinking text by default lose their earlier reasoning with no error.